**Q: My parser breaks whenever the reply's keys change. The shape I want gets assembled from a config at startup, so there's no class for it. What should I use with Claude?**

Use structured outputs on the Claude API. You send a JSON schema along with the request, and Claude's response follows that schema, so your parser knows which shape to expect.

No class is needed. A schema can travel as plain JSON, and that is the intended route when it doesn't start out as a type in your programming language. Three typical origins are a file, an OpenAPI spec, and code that builds the schema at runtime, which is your situation. Assemble the schema object from your config, set `additionalProperties` to `false` on every object, remove unsupported features, and pass it in `output_config.format`.